`BetaRequestMCPServerToolConfiguration` is an object in the Claude API's beta Messages reference with two fields. `allowed_tools` is an array of strings, and `enabled` is a boolean. Both are optional and both are nullable, so either one may be omitted or set to null.

```
BetaRequestMCPServerToolConfiguration object
  allowed_tools: optional array of string or null
  enabled: optional boolean or null
```